The plugin-settings skill in the plugin-dev plugin (anthropics/claude-plugins-official) recommends that a Claude Code plugin's README contain a template of its settings file. The template sits under a Configuration heading that tells users to create `.claude/my-plugin.local.md` in their project, and it is followed by the note "After creating or editing, restart Claude Code for changes to take effect." The skill's sample template is:

```markdown
---
enabled: true
mode: standard
max_retries: 3
---

# Plugin Configuration

Your settings are active.
```